**How to Run the Chief of Staff Agent's Runway Calculator**

The example Chief of Staff agent in Anthropic's claude-cookbooks repository, one of the Claude Agent SDK recipes, has a CLAUDE.md context file that lists a script named simple_calculation.py. The file calls it a "Quick financial metrics calculator for runway and burn rate analysis." Burn rate is the pace at which a company spends cash, and runway is how long its money lasts at that pace.

**Step 1: Locate the script.** The CLAUDE.md gives its path as `./scripts/simple_calculation.py`.

**Step 2: Prepare two arguments.** The first is the total runway and the second is the monthly burn, in that order:

```bash
python scripts/simple_calculation.py <total_runway> <monthly_burn>
```

**Step 3: Run it.** The CLAUDE.md supplies this example call, which passes 10000000 as the total runway and 500000 as the monthly burn:

```bash
python scripts/simple_calculation.py 10000000 500000
```

**Step 4: Read the result.** The script returns JSON with five fields:

- `monthly_burn`
- `runway_months`
- `total_runway_dollars`
- `quarterly_burn`
- `burn_rate_daily`

Three of these fields name the burn over a period, namely a month, a quarter and a day. The remaining two name the runway, once in months and once as a dollar total.